A language tutoring site sees traffic jump every Sunday night when students finish homework. Its developer wrote a token counter that watches the company's reserved per-minute allowance on the Claude API and reroutes calls by hand once the allowance runs out.

The counter is unnecessary. The allowance is a Priority Tier commitment, which buys prioritized handling for a set number of input and output tokens per minute. When requests exceed that committed capacity, the API moves them to the standard tier automatically. Standard is the default tier, served with best-effort availability. On the Messages API, `service_tier` defaults to `"auto"`, which uses Priority Tier capacity when it is available and other capacity when it is not.

The developer can see which tier served a call in the response's `usage.service_tier` field. This applies to organizations with an existing commitment, since new ones are no longer sold.